Every Monday at dawn, a scheduled job runs housekeeping for a museum's ticketing assistant. The volunteer who maintains it wants to add certificate renewal for the tunnel to the exhibits MCP server, but fears that a weekly job would replace a healthy certificate 52 times a year.

MCP tunnels on Claude Platform (research preview) handle this with one setting on `setup renew-cert`, the command that issues a new server certificate signed by the stored CA. Adding `--renew-before=720h` makes it a no-op when more than 30 days of validity remain, so it is safe to run on a fixed schedule.

```bash
docker compose run --rm setup renew-cert \
  --output dir:/path \
  --renew-before=720h
```

With the default 90-day (`2160h`) certificate, most Mondays change nothing, and renewal happens once 30 days or fewer are left. The flag must be present, because its default of `0` renews on every run.